**Briefing: the March 2026 skill-creator release**

*What was announced.* On March 3, 2026, Anthropic announced enhancements to skill-creator, its tool for authors of Agent Skills. With the update, skill-creator helps authors write evals (tests that check Claude does what is expected for a given prompt), run benchmarks, catch regressions, improve skill descriptions and keep skills working as models evolve.

*Why Anthropic built it.* Anthropic said that since it launched Agent Skills the previous October, it had noticed that most authors are subject matter experts, not engineers. These authors know their workflows, but they lacked tools to tell whether a skill still works with a new model, whether it triggers when it should, or whether an edit actually improved it. The aim was to bring some of the rigor of software development, namely testing, benchmarking and iterative improvement, to skill authoring without requiring anyone to write code.

*Where to get it.* At announcement, all the updates were available in Claude.ai and Cowork, where a user starts by asking Claude to use the skill-creator. Claude Code users can install the plugin or download it from Anthropic's repo.

*The longer view.* Anthropic suggested that the line between "skill" and "specification" may blur as models improve. At the time, a SKILL.md file was essentially an implementation plan: detailed instructions telling Claude how to do something. Over time, Anthropic said, a natural-language description of what the skill should do may be enough, with the model working out the rest. It called the eval framework a step in that direction, because evals already describe the "what," and that description may eventually be the skill itself.